`-H "Authorization: Bearer $(ant auth print-credentials --access-token)"` is the cURL option that attaches an `ant` CLI sign-in to a Claude API request. The inner command supplies the access token that `ant auth login` stored on your computer, and the shell places it in the `Authorization` header.

```bash
-H "Authorization: Bearer $(ant auth print-credentials --access-token)"
```

Add the option to every cURL request you send. The Claude SDKs and the `ant` CLI need no such step, because they find the stored token on their own.